Before signing off on a new vendor, a bank's procurement officer asks a simple question: which model is actually doing the work underneath? The vendor is Athena Intelligence, a startup whose AI-native workspace and autonomous agent take on repetitive knowledge work. Anthropic's case study on Athena gives the answer in two statements. Claude powers the vast majority of autonomous work on the Athena platform, and Claude serves as the core intelligence layer across every major Athena workflow. The case study says Athena selected Claude for that layer because of capabilities that proved decisive in production. The officer can record Claude as the model behind the platform's core intelligence layer, while noting that the claim is "the vast majority" of autonomous work, not all of it.